**Q: Claude is smart, so even for a delicate step-by-step operation I should just describe the goal in words and let it work out the rest. Right?**

A: Not according to the skill-creator skill in Anthropic's financial-services repository. For that kind of work it recommends low freedom, which means specific scripts with few parameters. It names three conditions that call for low freedom: operations are fragile and error-prone, consistency is critical, or a specific sequence must be followed. A delicate step-by-step operation fits those conditions. The skill-creator skill compares the situation to a narrow bridge with cliffs, which needs specific guardrails. It recommends text-based instructions for cases such as those where multiple approaches are valid.